Claude Opus 5.6 matches Claude Opus 4.8 on capacity, with a 1M-token context window and 128K max output. It differs elsewhere. Its input / output price is $4 / $20 per million tokens against $5 / $25, and its reliable knowledge cutoff is Oct 2026 against Jan 2026. Adaptive thinking is always on in Claude Opus 5.6, and its default effort on the Claude API is `medium`, whereas Claude Opus 4.8 defaults to `high`.